**What does Claude in Chrome need when I'm on web or mobile?**

*I assumed the Chrome extension always needs a connected computer. Is that still true?*

Not always, since it depends on where you start the task. Claude in Chrome is the extension that lets Claude work in your own Chrome browser.

From the web, Chrome must be open with the extension signed in. A connected computer isn't needed, with two exceptions: your organization requires trusted devices, or you're on the legacy layout, where the message box shows **Chat** and **Cowork**.

From your phone, the conversation does need a connected computer. The Claude Desktop app doesn't have to be open for that.